**Q: Our HR system, budget and ledger never agree on how many people we employ. Is there a worked example of using Claude for that?**

Yes. Claude Academy has a use case called "Reconcile headcount," a Finance workflow for Claude Cowork listed at 10 minutes. Its goal is to get three records agreeing on who is on the books: the HRIS (the HR system holding the employee roster), the budget (the approved headcount plan), and the general ledger, or GL, where payroll is posted. In the example, Claude compares a Workday roster, an FY26 headcount plan and March payroll, matches them by cost center and employee ID, and writes a reconciliation by cost center to the close folder.